**Q: How do I get Firetiger to keep watching one part of my system from Claude Code? Is there a rule syntax to learn?**

You describe the goal in plain English. The Firetiger plugin for Claude Code has a command for this:

```
/firetiger:create-agent
```

It creates an autonomous monitoring agent based on the goal that you state. Two example goals from the plugin's marketplace listing are "monitor API routes for errors and slow responses" and "watch for authentication failures." The monitoring is always-on, and you can spin up an agent for any part of your system.